**Timeline: the end of fast mode for Claude Opus 4.8**

Fast mode is the feature that a request turns on with the setting `speed: "fast"`. For Claude Opus 4.8, whose model identifier is `claude-opus-4-8`, the feature is being removed, and two dates mark the process.

*October 30, 2026.* Anthropic posted a changelog entry, labeled Deprecated, titled "Fast mode for Claude Opus 4.8 ends on November 30." This entry was the announcement of the deprecation. It set the end date one month later and named Opus 5.5 as the model to migrate to.

*November 30, 2026.* Fast mode for Claude Opus 4.8 ends on this date.

*After the removal.* A request that pairs `claude-opus-4-8` with `speed: "fast"` returns an error. The changelog spells out the consequence: any app sending such requests will start failing unless it changes. An application that was built on this pairing and is left untouched falls under that warning.

The path Anthropic gives for keeping fast mode involves a single edit. The developer replaces the model identifier `claude-opus-4-8` with `claude-opus-5-5`, the identifier for Opus 5.5. The speed setting needs no edit, and `speed: "fast"` stays exactly as written. The changelog summarizes the whole matter in two sentences: "After removal, fast requests to Claude Opus 4.8 return an error. Migrate to Opus 5.5 to keep using fast mode."